Getting a React Native app into a Zoom Video SDK session splits the work between a server and the app. The server side contributes one thing, a signed Video SDK JWT. Everything else happens in the app, which assembles a join config, invokes `joinSession`, and from then on lets event callbacks determine what the UI shows. This four-step sequence is called the session join pattern, and it appears in the Video SDK React Native skill of the partner-built Zoom plugin for Claude, found in the GitHub repository anthropics/knowledge-work-plugins.